A reservations agent at a lakeside hotel is watching a guest's booking page from her own screen. The guest says, "I have the calendar open, which day should I click?" The agent sees no calendar at all, and then a date appears in the field once the guest picks one.

This is a known limitation of the Zoom Cobrowse SDK, which the hotel uses for co-browsing, meaning an agent views the customer's web page in real time. The `zoom-cobrowse-sdk` skill in the partner-built Zoom plugin (anthropics/knowledge-work-plugins) lists three controls as only partially synchronized: drop-down boxes, date pickers and color pickers. For each of them, only the selected result is synchronized.

The agent tells the guest which date to choose and then confirms the selected value on her side. The same applies to the room-type drop-down box.